Picture a Ruby job that starts more simultaneous Claude API calls than its client has connections. The extra calls wait in line until a connection frees up, and the clock for their timeout keeps running while they wait. With a short limit such as `request_options: {timeout: 5}`, that waiting uses up part of the five seconds. This is how the connection pool of `Anthropic::Client` in the Anthropic Ruby SDK behaves once all of its connections, 99 by default, are checked out.